**Finding a place for staff to ask data questions**

Priya runs operations at a furniture wholesaler. People in sales, warehousing and finance keep sending her questions about the company's numbers, and she wants a tool that lets all of them ask those questions themselves while working from the same definitions.

One candidate is Omni Analytics, which appears among the agents and products in the Claude Marketplace. It is listed as an AI analytics platform powered by Claude. Omni describes itself as built on a governed semantic layer, a shared set of logic and context about an organization's data that is managed by its data team. In Omni's words, "Everyone can ask data questions through Omni's governed semantic model and context." For Priya, that means the questions from each department would go through one governed model of the data.